**What's in scope for Anthropic's Admin API? Need a list for a planning doc.**

*Specifically: are encryption keys and rate limits in there, and can it run prompts?*

Both topics are in, and prompts are out. The Admin API, served under `https://api.anthropic.com/v1/organizations/*`, manages the organization itself and does not send messages. It covers members and roles, invites, workspaces and workspace members, API keys, rate limit reports, usage and cost reports, service accounts, workload identity federation (WIF) and customer-managed encryption keys (CMEK). Rate limits appear there as reports. User profiles for your end customers belong to a separate API, so plan those as their own item. Calls to Claude go through the Messages API, which doesn't accept an Admin API key.